**Which Claude Enterprise prerequisite is finished last, and why**

People whose accounts move into a Claude Enterprise organization must be able to sign in afterward, and that depends on identity groundwork such as enforced single sign-on and live provisioning. For this reason, admins leave one of the four must-do prerequisites for group setup until the end: domain claiming, which brings sign-ins on the company's email domain inside the organization. It still has to be on before groups are set up, since members on an unclaimed domain can sign up outside the organization, where none of its controls reach them.